**The Tinydot plugin for Claude**

Tinydot is a plugin listed in the Claude marketplace for people who keep tinydot sites. Its listing says it lets a user write, edit, review and customize those sites, and it names two ways of reaching them: from the tinydot folder on the user's Mac, or through the tinydot connector anywhere.

The plugin bundles three kinds of component. The first is a connector named Tinydot, which connects to mcp.tinydot.com. The second is a pair of skills, tinydot-content and tinydot-sites, each described by the situations in which it should be used. The third is a set of six slash commands that a user invokes by name: /customize, /draft, /edit, /import, /review and /sites.

The two skills are defined along different lines. The tinydot-content skill is defined by subject matter. It is for work on tinydot sites, pages, markdown content, wikilinks, embeds, frontmatter or site customization, and it activates for any task that involves editing or publishing tinydot content.

The tinydot-sites skill is defined by where the person is working. It applies when someone is working on their tinydot sites and the tinydot folder is not on the computer in use. The listing names Claude on the web, Claude on a phone and Cowork as the cases it has in mind. In those settings the skill makes and changes sites through the tinydot connector, which is the route that the plugin's description offers for working anywhere.